A free in-class or at-home activity, made in seconds from a set of flashcards, is what teachers are offered by the Quizlet plugin for Claude. The claim appears in the plugin's Claude marketplace listing, which asks "Teaching a class?" and says to review the flashcards before converting them into the activity. The cards themselves are generated inside Claude from a prompt, a file or notes.